Case-closing memos under the `/semester-handoff` skill always need the professor's sign-off before the case is marked closed in the handoff document. The skill is in the legal-clinic plugin of Anthropic's claude-for-legal repository, where a clinic picks one of three supervision styles: formal review queue, configurable flags or lighter-touch. That choice does not alter the rule for closings. Even under lighter-touch, case-closing memos still route to the professor before closure.